# Timeline: a data export narrated step by step

A support agent built on `claude-sonnet-5-6` has a custom tool that exports a customer's order history from another system, a job lasting several minutes. It uses async tools, a stable feature of the Claude Messages API. An ordinary tool call would receive one result and freeze the conversation until that result came. An async call receives more than one, so the conversation moves while the export runs.

1. **The call.** Claude requests the export with a `tool_use` block.
2. **The immediate answer.** The application starts the job and replies right away with a `tool_result` block whose `status` is `"running"`.
3. **Other work.** With the call open, Claude is free to use another tool, such as a quick account lookup, to tell the user what is happening, and to answer the user's next message.
4. **A progress update.** The application chooses to report that half the records are written. It sends a late result, which is any result after the first for the same call, and marks it `status: "running"` once more. The call remains open.
5. **Nothing left to do.** Claude has no more to say or do until the export lands, so it calls the wait tool. The application declared this tool in `tools`, and the application is also what answers it. Claude could instead have ended its turn at this point.
6. **The outcome.** The export completes, and the application puts its output in another `tool_result` block, this time without the running status.
7. **The answer.** Claude replies to the user with the result in hand.

The export call collected three results here: the first, one progress update and the outcome.